**When you don't want a connector's app in a Claude conversation**

Some people want a connected service's other tools in Claude but not the app that it displays in the conversation. The way to get this is to block the specific tool that opens the interactive connector's app. There is a cost: blocking removes the tool from Claude entirely, not only its display. If "Show my open tasks" previously opened a task tracker's app, Claude may have no answer to that request afterward. Only the tool set to **Blocked** is affected, and every other tool in the connector continues to function.